**The conservative RTMS profile**

The conservative profile in the Zoom plugin's RTMS bot example targets cost-sensitive batch processing. The plugin is a partner-built Claude plugin in anthropics/knowledge-work-plugins, and RTMS is Zoom's Real-Time Media Streams. Under this profile the bot tries its initial connection 3 times with 10s between tries, reconnects mid-stream at most 2 times from a 5s base delay, and sends a keep-alive ping every 15s.

```bash
export RTMS_CONNECTION_MAX_ATTEMPTS=3
export RTMS_CONNECTION_RETRY_DELAY_MS=10000     # 10s
export RTMS_RECONNECT_MAX_ATTEMPTS=2
export RTMS_RECONNECT_BASE_DELAY_MS=5000        # 5s
export RTMS_KEEPALIVE_INTERVAL_MS=15000         # 15s
```